A consultant receives five multi-tab workbooks from a client's crypto accounting system, with no note saying what each one is. She wants to label them quickly.

According to the tres-report-analyzer skill in the TRES Finance plugin for Claude Code, tab names plus one column often settle it. Realized Gains & Losses has `Summary Per Asset`, `Summary Per Year`, `Summary per Tx Activity` and `raw_data` with a Realized Gain column. Asset Balances V2 has `Asset Balances - PT`, `Cost Basis` and `raw_data`. Asset Balances - Archives has `Fiat Value Summary`, `Amount Summary By Application`, `Amount Summary` and `raw_data`. Asset Roll Forward has `Overview` and `raw_data` with a Safety Check column. ERP Pre-Sync has `Chart of Accounts Summary` and `raw_data` with Configuration Status.

Claude uses these signatures when she uploads each TRES file, and asks her to confirm any it cannot identify.